**"Proxy rule" covers more than domain entries in Claude Tag**

*I count `ccr_agent_proxy_rule_created` events to track how many domain entries we've added, and the total runs high. I thought a proxy rule was just a domain entry.*

That definition is too narrow. In Claude Tag's Activity Feed, a proxy rule is either a domain entry or the hosts and paths that get a Bundle credential. Adding a credential records `ccr_agent_proxy_rule_created`, changing its hosts or paths records `ccr_agent_proxy_rule_updated`, and deleting it records `ccr_agent_proxy_rule_deleted`, so credentials are inflating your count.

A credential's rule events have the same fields as a domain entry's: `hosts`, `ports`, `methods`, `hosts_truncated`, `ports_truncated`, `path_pattern_count` and `action`. None holds a secret or path text. The Claude Tag API is in beta for Claude Enterprise organizations only.